# `FileChangedHookInput` in the TypeScript Agent SDK

`FileChangedHookInput` defines the input of the `FileChanged` hook event in the TypeScript Agent SDK (`@anthropic-ai/claude-agent-sdk`). It adds two required data fields to `BaseHookInput`. One is the string `file_path`. The other is `event`, which is restricted to three literals: `"change"`, `"add"` and `"unlink"`. Its `hook_event_name` is fixed to `"FileChanged"`.

```typescript
type FileChangedHookInput = BaseHookInput & {
  hook_event_name: "FileChanged";
  file_path: string;
  event: "change" | "add" | "unlink";
};
```